Halfway through setup, a site reliability engineer is asked to approve access to her error tracker a second time. She already signed in ten minutes ago and asks whether the first login, or a pasted token, could be reused.

The Sentry autofix quickstart (anthropics/claude-quickstarts) uses two separate Sentry OAuth grants with different jobs. Claude Code's plugin credential serves the setup conversation. The grant that `npm run sentry-login` saves to the vault serves the Claude Managed Agents sessions that webhooks start. The project's CLAUDE.md tells Claude to explain this before the second sign-in.

Neither shortcut is allowed by those instructions. Claude is told never to inspect or copy Claude Code's credential storage, and never to put a Sentry API token in `.env`, a shell variable or the agent prompt. She completes the second approval through `npm run sentry-login`.